**How scheduled prompts are marked in the TypeScript Agent SDK**

When someone clicks **Run now** on a cloud scheduled task, or its schedule, API trigger or GitHub trigger fires, the task's stored prompt is delivered into a Claude Code session as a task notification. Claude Code presents that prompt to the model as the work assigned to the session, and the accompanying notice differs from the one on other task notifications. Runs that an application declares as scheduled, possible from TypeScript Agent SDK v0.3.280, get the same treatment. Both cases show up, on Claude Code v2.1.213 or later, with the subkind `scheduled-trigger` in the message's `origin`.

```typescript
{ kind: "task-notification", subkind: "scheduled-trigger" }
```